**Q: Which git operations work against GitHub in Cowork?**

A: When a Cowork task on your computer can reach `github.com`, the host is download-only.

- Works: `git clone`, `git fetch` and `git pull` over HTTPS.
- Blocked: `git push`, other uploads, Git LFS and SSH remotes (`git@github.com:`).

These limits are lifted when **Which sites to allow** is **Any website** on individual plans, or when **Domain allowlist** is **All domains** on Team and Enterprise plans. Claude Desktop also doesn't block these uploads if your organization deploys it with its own model provider. Otherwise, push from a terminal on your own computer. The download-only limits aren't a security boundary; don't depend on them alone to keep data inside the virtual machine that runs the shell commands.